Picture a job in which each Claude API request opens with a different customer's document and nothing shared comes before it. One request's beginning never matches another's, and prompt caching can only reuse a matching beginning. Marking these requests for caching would write a fresh entry on each call, charge the write premium each time and never produce a read. Requests like these should go out without the following marker:

```json
"cache_control": {"type": "ephemeral"}
```